The `ant` CLI worker for Claude Managed Agents self-hosted sandboxes does not mount memory stores. A session with a store attached still runs, but `/mnt/memory/<store-name>/` holds nothing for the agent and no changes sync back. The CLI poller can still be combined with memory stores: leave `ant beta:worker poll --on-work` running on the host, and inside the per-session sandbox run the SDK worker's `EnvironmentWorker.handle_item()`, which services one already-claimed work item.